An IT administrator supporting a corporate law department is asked why the regulatory digest covers certain agencies and ignores others. She wants to find the one place where those choices are stored.

For the `reg-feed-watcher` skill in the regulatory-legal plugin of anthropics/claude-for-legal, that place is a single file, which the skill tells Claude to load as its first step:

```
~/.claude/plugins/config/claude-for-legal/regulatory-legal/CLAUDE.md
```

Four things come from it. The watchlist names the regulators being followed. The materiality threshold decides what passes the filter. The feed configuration lists the feeds, including any regulator RSS URLs. The digest output path is read only if one has been set. To change what is covered, she can edit this file directly or run `/regulatory-legal:cold-start-interview --redo`.